# Timeline: Who Has the New Policy at Each Moment?

A developer requires approval for the toolset of an agent called `deployer` in Claude Managed Agents on Amazon Bedrock (beta). The policy `{"type": "always_ask"}` makes each call wait for a person. A coordinator also lists `deployer` among its agents. This timeline shows how coverage grows.

**13:00, first update.** `always_ask` goes on the toolset's `default_config.permission_policy` and on the `configs` entries that showed another policy.

**13:10, read-back.** One entry still shows a different policy. The developer updates again with `{"type": "always_ask"}` on it. Because this request also replaces `tools` (C#, Go: `Tools`), it carries everything worth keeping, including an entry that disables a tool.

**13:15, still uncovered:**

- new sessions of the coordinator
- new sessions that name an older `deployer` version
- new sessions that override the agent's tools
- every session that already existed

**13:30, coordinator update.** The coordinator now names the new `deployer` version. The request contains the whole agent list, since it replaces the list, and the other entries keep their `version` (C#, Go: `Version`). The coordinator's new sessions now get the change.

**14:00, session starters.** One job named an older version, so the developer points it at the new one. Another sends a tools override, which replaces the agent's tools. The override receives its own `always_ask`, on the toolset and on each entry that names another policy.

**14:30, old sessions.** An agent update doesn't reach sessions that already exist. The developer archives each existing session of `deployer` and of the coordinator, and starts a new one in its place.